**Q: Our test included a Claude API latency option that raises the bill. How can finance see which part of the speedup needs the extra money?**

Open the report with two results side by side. One is the best configuration at no more than today's cost, and the other is the best configuration within your cost limit. Give each the same four figures: seconds, quality, cost per task and the number of runs behind it.

The first result shows what the changes deliver with no money added. The gap between the two is what the extra spending buys, which answers finance's question directly. Use this layout whenever a lever that costs money was measured; reporting only the faster, dearer configuration hides what the other changes contributed.